# Questions and answers: what moves between Claude and OneLogin during SSO setup

Configuring single sign-on (SSO) for Claude with OneLogin is largely an exchange of values between two screens. These answers cover Team plans, Enterprise plans, and Console organizations with a parent organization.

**Should I ask Support for the Entity ID and ACS URL?**
No. The Audience (Entity ID), the ACS URL and the SCIM credentials appear in the WorkOS setup flow, which is part of your Claude organization's settings. Begin the SSO setup there and keep it open while you work in the OneLogin Admin portal.

**Which values go from Claude into OneLogin?**
The Configuration tab of the Claude app in OneLogin receives three: Audience (EntityID), ACS (Consumer) URL, and ACS URL Validator. For the validator, use an exact match of the ACS URL or a regex. Organizations that use SCIM provisioning (Enterprise plans and eligible Console organizations only) also enter the SCIM Base URL and Bearer Token in the Provisioning tab.

**What goes from OneLogin back to Claude?**
The Issuer URL metadata travels in that direction. It is downloaded from the app's SSO tab in OneLogin and uploaded in the WorkOS setup flow at the point where the flow asks for it.

**When is Support the right contact, and what do they need?**
Contact the Claude Support team if you run into issues with the setup. Include your OneLogin domain, and attach a screenshot that shows your SAML configuration.